A design engineer named Ingrid is laying out a table of past agent conversations for a desktop app. She wants columns that never come out blank, and she doesn't know which pieces of metadata she can count on for every row.

`SDKSessionInfo` is the metadata type that the TypeScript Agent SDK returns from `listSessions()`. Three of its fields are not optional. `sessionId` is a string holding the session's unique identifier, a UUID. `summary` is the display title, which is a custom title, the most recent prompt, an auto-generated summary, or the first prompt. `lastModified` is a number giving the last modified time in milliseconds since epoch.

```typescript
import { listSessions } from "@anthropic-ai/claude-agent-sdk";

for (const s of await listSessions({ limit: 10 })) {
  console.log(s.sessionId, s.summary, new Date(s.lastModified));
}
```

Ingrid can build her fixed columns from those three, since the type's remaining fields may be `undefined`.